Only one thing is cached when Claude's tool inputs are checked against a developer's schema: the JSON schema itself, kept for at most 24 hours after it was last used. Neither the prompts nor the outputs from Claude are stored. On those terms, strict tool use in the Claude API (enabled by `strict: true`) counts as eligible for zero data retention on a qualified basis. Covered Models are subject to restrictions.